Sorbet types and streaming helpers mark one official Claude API client, while Pydantic models with both sync and async clients mark another. The first description fits Anthropic's Ruby SDK, a gem called `anthropic` on RubyGems. The second fits Anthropic's Python SDK, whose PyPI package is likewise called `anthropic`. The two also match on their latest version number, which is `2.25.0` for each.